The head of technology at an investment firm has to choose an AI tool for the fund accountants. They spend their days in spreadsheets, follow fixed rules, and face auditors who review what they produce. He wants to know which Claude product fits that work and why.

According to Anthropic's guide "The AI investment firm", fund finance suits Claude for Excel, used alongside the rest of the Claude for M365 suite, with fund-administration skills. The guide gives two reasons: the work follows set rules in Excel, and it gets audited.

A skill can hold the team's own procedure. In the guide's month-end example, the finance team saves its checklist as a skill and Claude works through it. The guide suggests beginning with the month-end close and with a shadow net asset value (NAV) calculation checked against the fund administrator's.